**Q: I assumed anything multi-agent is opt-in, so a Claude Managed Agents agent can't invent helpers until I enable that. Correct?**

Not once the definition uses the `multiagent_20261001` type:

```json
{
  "multiagent": { "type": "multiagent_20261001" }
}
```

With that type, `subagents` (direct delegation) and `workflows` (background programs that run many agents) both start out enabled. Each of the two has an `inline_agents` setting of its own, and that is enabled by default as well. Inline agents are unsaved agents that the agent or a workflow defines when it hands out work. To stop them, turn off `subagents.inline_agents`, `workflows.inline_agents`, or both. These defaults belong to the beta multiagent orchestration feature, and the type is unavailable on Amazon Bedrock, which takes only `coordinator`.